**Q: We've had extended thinking running for a while and I've never hit a redacted response in development. How am I supposed to test that code path if it only shows up occasionally?**

You don't have to wait for one. For testing purposes, you can force Claude to return a redacted thinking block by sending a special trigger string.

In normal use of extended thinking through the Claude API, a redacted thinking block replaces the readable reasoning text when internal safety systems flag Claude's thinking process, and it carries that thinking in encrypted form. Triggering one on purpose lets you verify that your application handles redacted responses gracefully and doesn't crash when encrypted content arrives where it expected readable reasoning.